**The Enforcing state of Inference hooks**

Enforcing is the state of Claude Enterprise Inference hooks in which a deny verdict from the AI security server blocks the request. It applies when **Enforce verdicts** is on and **Mode** is **Allow the request** or **Block the request**. Both modes honor a deny. They differ only in failure cases: they decide what happens when the server is unreachable or verdicts time out. Switching **Enforce verdicts** off ends all of this, since the server is then never contacted and nothing is inspected.